`hubspot.contacts.createActivity(contactId, ...)` is the call that the Zoom plugin's Form Completion Assistant use case (in anthropics/knowledge-work-plugins) uses to record a co-browsing session in HubSpot. Co-browsing here means a support agent guiding a customer through a web form in real time. The activity has the type `"cobrowse_assistance"`, a timestamp, and three properties: `form_type`, `duration` and `completed`.

```javascript
await hubspot.contacts.createActivity(contactId, {
  type: "cobrowse_assistance",
  timestamp: Date.now(),
  properties: {
    form_type: "loan_application",
    duration: sessionDuration,
    completed: formCompleted
  }
});
```